**Making `jj` act as Escape in Claude Code's Vim mode**

A Vim user who wants to type `jj` in INSERT mode and have it work as Escape might look first at Claude Code's keybindings file. That file is the wrong place, because Vim motions aren't remappable through it. Mapping a two-key INSERT-mode sequence like `jj` to Escape is done in your user settings, with the setting called `vimInsertModeRemaps`.